Beatriz coordinates a sponsored Model Context Protocol (MCP) working group and has just opened the pull request that adds its founding document. Three members of her group have already read it and left approving comments, and she wonders whether that counts as the review.

Feedback from members can improve the text, but the review named in the MCP charter submission process comes from a Core Maintainer. A Core Maintainer reviews the pull request that submits a group charter, as outlined in the "Amending or retiring a group" requirements. This holds for working groups and interest groups.

Beatriz can read those requirements to see how the review is set out. She can also confirm that her pull request contains the charter file, the navigation entry in `docs/docs.json` and the line under "Current groups".